**Cautious upgrader: I'd like to bump to the newest major SDK version when we adopt Claude Models on Google Cloud (Anthropic managed). Should be a drop-in change, yes?**

Upgrading is the right move, since the latest release of each SDK is the one to use on Claude Models on Google Cloud (Anthropic managed). Don't count on it being drop-in. The newest major versions send API version `2026-10-21`, and that version rejects some requests that older code sends. Code that worked on an earlier major version may therefore need changes, so review and test your existing requests as part of the upgrade. Note also that the SDK clients for this platform, the ones with `GoogleCloud` in the name (`googlecloud` in Go), are in beta.